Users of a database migration assistant tend to type "fix the schema," watch it start, and then drip in table names, goals and restrictions over six more messages. The assistant runs on Claude Opus 4.8, and this pattern works against it: vague or incomplete requests revealed bit by bit across several user turns tend to lower token efficiency, and sometimes performance too.

The developer can redesign the opening screen to collect the task, the intent behind it and the relevant constraints, and send them together as the first human turn. Claude Opus 4.8 is more autonomous than prior models, so a clear, accurate and well-specified description upfront helps it apply the most autonomy and intelligence. It also keeps down the extra tokens that the model spends after later user turns.